Ads Manager reports, complete with breakdowns, can be pulled into Claude through a plugin made by Markifact, according to that plugin's Claude marketplace listing. The listing credits the reporting to Markifact's Facebook Ads MCP, the same MCP it says builds campaigns and manages budgets. Users find it in the marketplace as Facebook Ads by Markifact.